The solo path of `/cold-start-interview`, the setup skill in the litigation-legal plugin of Anthropic's claude-for-legal repository, asks how often and in what form the lawyer updates clients, and what their default posture is on settlement conversations with a client. It captures the lawyer's own case-value or exposure framework. It also asks whom the solo calls for a second opinion: a name, a role, or "nobody — I decide on my own". A written client update is treated as the solo equivalent of an in-house board memo, and if a redacted one is shared, Claude is told to extract its structure and tone for the house-style section.